**Giving a slow site more time in Claude Code**

A slow website can stay silent long enough that Claude Code shows `No data for <n>s. The site or this network isn't answering.` When slowness of the site is the cause, you can allow a longer wait by setting the environment variable `CLAUDE_CODE_WEBFETCH_SILENCE_MS`. Its unit is milliseconds, and the value should be longer than the seconds reported in the message. The example value below equals 90 seconds:

```bash
export CLAUDE_CODE_WEBFETCH_SILENCE_MS=90000
```